**Reducing drift between Terraform and live Slack channel settings**

A team manages Claude's Slack settings with Terraform through the Claude Tag API, a beta for Claude Enterprise organizations. Colleagues keep adjusting the same settings by hand, some in Slack and some in claude.ai, and each adjustment takes effect because the most recent change prevails. The live values no longer match what Terraform applied. The remedy for this is Claude Tag read-only mode, which blocks the majority of manual changes, though not every one of them.